An engineer runs a video transcoding bot in which Claude starts a long render, hears that it is still going, and receives the finished file later. After she switched the model, the Messages API began rejecting requests with a 400 error containing `does not support async tools`.

Her bot relies on async tools. A request uses them if it has the wait tool, a running result (`status: "running"`), or a late result, and the new model doesn't support them.

She has two options. The first is to use a model that supports async tools. The second keeps the new model and turns the async calls into ordinary calls. For that, she ends each running call, replaces each call's first result in `messages` with one final result holding the output, removes the late results, and removes the wait tool from `tools`.